The save call returned, so a junior developer at a furniture-assembly help desk vendor marks storage as finished and opens the next setup task for serving Claude from Google Cloud. His reviewer asks how he knows that Anthropic accepted the bucket.

Saving settings for Enterprise Frontier Safeguards (EFS, in beta) starts a check: Anthropic examines each bucket and key, which usually takes about half an hour. The result comes from retrieving the settings, shown here with the Python SDK and the number of the project that calls Claude:

```python
import anthropic

client = anthropic.Anthropic()

controls = client.beta.organization.providers.google.projects.data_controls.retrieve(
    "123456789012"
)

print(controls)
```

He repeats this until every bucket and key shows the status `active`, and only then moves on to turning on EFS. When a check fails, the response names the problem. He fixes that and saves the settings again.